**Which field and event reveal a schema mismatch, and which stays blank**

A Java developer sees `Optional.empty()`, a Ruby developer `nil`, a Python developer `None`, and a raw JSON reader `null`: that is `stop_details` after a Claude model later than Claude 5.5 fails to match a structured outputs schema. The useful information sits in the stop reason instead. Streaming clients of the Claude API read it from the `message_delta` event, where its value is `schema_enforcement_failed`.